**Checking the debug log for a 200K context warning in Claude Code**

From v2.1.305, an interactive Claude Code session no longer prints a startup message on stderr when its 200K cap is not being applied; earlier versions did. The message now lands in the debug log for interactive sessions, as it does for background sessions and for runs using `--output-format json` or `stream-json`. Add `--debug` and read `~/.claude/debug/<session-id>.txt`. Only non-interactive runs with text output show it on stderr. The message is the warning `CLAUDE_CODE_DISABLE_1M_CONTEXT is set, but the 200K limit isn't enforced for <model>`.